Deferred or dropped? After a failed call to the browser use tool (`browser_toolset_20260801`) on the Claude API, the answer depends on the event. A `download_started`, `download_completed` or `download_failed` entry is deferred: hold it and report it with the next result that succeeds. A `tab_opened` entry is dropped: the new tab surfaces only as a row in that next successful result's `tabs` list. Both rules follow from the shape of the failed result, which has no room for a `browser_state` block or its `state_changes` array once it is flagged `is_error: true`.